**Why a saved effort level may not take effect**

When Claude Code runs a model at a level other than the one you saved in user settings, check for a stronger source. The `--effort` flag can override a saved level, and so can a higher-precedence file, such as your organization's managed settings. Claude Code decides model by model, choosing the top-ranked file that has something to say about that model. A file qualifies through a top-level `effortLevel` that applies to the model or through the model's `effortLevel` in `modelSettings`.